An attacker using model-assisted code analysis will find static API keys and shared service-account passwords early, Anthropic warns. AI agents authenticating to databases, APIs and other services should instead use tokens that are short-lived, narrowly scoped and issued by an identity provider. Anthropic's "Zero Trust for AI Agents" names such tokens the new baseline for service authentication and no longer accepts static keys or shared passwords even at its lowest tier, Foundation.